Between the moment a person says yes to a browser action and the moment it executes, the webpage may change. What the person approved was the page as described in the most recent state report of the browser. This limit applies to approvals from the `confirm` callable of the browser toolset, the beta class that runs Claude's browser use tool in the Python and TypeScript SDKs.